**Q: Can I let Claude's Small Business plugin set my prices and decide which contracts to sign? I'd love to get that off my plate.**

Those calls stay with you. In the Small Business plugin, Claude prepares the work and shows you what it found, while the big decisions belong to you and your professionals. That covers what to charge, what to sign and what to send your accountant. Claude can still take on the preparation. The `contract-review` skill writes a plain-English summary, a red-flag list and a marked-up redline, and `month-end-prep` writes the close packet for your accountant. Whether to sign the contract or send the packet is your decision.